**Q: I have OpenCV frames. Can I pass them straight to a Zoom virtual share, or do they need converting?**

They need converting first. The virtual share example in the Zoom plugin's Windows Meeting SDK guide turns each BGR frame into YUV420 (I420) with `cv::cvtColor`, then hands the bytes to `sendShareFrame` on `share_sender_`, the `IZoomSDKShareSender*` that the SDK supplied when sharing began. The length argument is `yuv.total() * yuv.elemSize()`. Between frames the loop sleeps 33 milliseconds.

```cpp
cv::Mat yuv;
cv::cvtColor(frame, yuv, cv::COLOR_BGR2YUV_I420);

char* buffer = (char*)yuv.data;
int width = frame.cols;
int height = frame.rows;
int frameLen = yuv.total() * yuv.elemSize();

share_sender_->sendShareFrame(buffer, width, height, frameLen);
std::this_thread::sleep_for(std::chrono::milliseconds(33));
```

Width and height come from the original `frame`, while the buffer and its length come from the converted `yuv` matrix.